# Briefing: The Relativity Plugin for Claude

**What it is.** Relativity is a plugin in the Claude marketplace, listed at claude.com/marketplace/plugins/relativity. Users add it with the "Add to Claude" button. The listing describes its purpose in one line: "Stand up matters, manage workspaces, govern access, and analyze usage in RelativityOne." It carries the tagline "Organize Data. Discover the Truth. Act on It."

**How large the toolset is.** The listing names 24 tools, which are the individual operations the plugin provides for working in RelativityOne. Every tool name begins with the prefix `relone_`. The list opens with `relone_connection_status` and closes with `relone_list_object_types`.

**Clients and matters.** Six of the 24 tools deal with two kinds of RelativityOne record, the client and the matter. Each kind gets the same three verbs, which are list, create and edit:

- For clients: `relone_list_clients`, `relone_create_client`, `relone_edit_client`
- For matters: `relone_list_matters`, `relone_create_matter`, `relone_edit_matter`

**Users and groups.** Another six tools concern RelativityOne users and the groups they belong to. Two of them enumerate each kind of record: `relone_list_users` and `relone_list_groups`. Two change membership: `relone_add_user_to_group` and `relone_remove_user_from_group`. The last two, `relone_list_user_groups` and `relone_list_group_users`, have mirrored names, one leading with the user and the other with the group.

**Arithmetic check.** The client and matter tools and the user and group tools together make twelve, exactly half of the Relativity plugin's 24. The `relone_` prefix appears on all of them, so a name such as `relone_edit_matter` follows the plugin's naming pattern, while a tool name without that prefix is not among the 24 listed.